After seeing a colleague's Python code convert server tools with one function call, a developer building a drone fleet monitor in Rust goes looking for the equivalent. Her telemetry tools sit on a remote Model Context Protocol (MCP) server that has a URL.

She won't find it: the Anthropic Rust SDK doesn't have client-side MCP helpers, the functions that convert between MCP types and Claude API types. To use a remote server's tools from Rust, she sets the `mcp_servers` API parameter instead. It is part of the MCP connector, a beta Messages API feature that connects to remote servers without a separate MCP client. The request body carries the server and a matching `mcp_toolset`:

```json
{
  "mcp_servers": [
    {
      "type": "url",
      "url": "https://mcp.example1.com/sse",
      "name": "telemetry",
      "authorization_token": "YOUR_TOKEN"
    }
  ],
  "tools": [
    {"type": "mcp_toolset", "mcp_server_name": "telemetry"}
  ]
}
```